**What's the "process completion problem" in finance AI?**

Anthropic uses the phrase in its article "Building AI agents for financial services" to explain why the move from traditional AI to AI agents matters so much in finance. Financial workflows need more than information. To actually complete a transaction and maintain compliance, actions have to be taken across multiple systems. A tool that only supplies answers leaves those cross-system steps undone, and that gap is the process completion problem. Anthropic's position is that agents, being autonomous systems able to take actions within existing financial workflows, can bridge those gaps.